A maintenance planner has just seen the plant's maintenance system connected and wonders how the rest of her Claude tools will know to use fresh data from it. In the Claude for Manufacturing plugin, the answer sits in the plant profile, the setup record that the custom-connector skill finds and reads at the start. Once a system is connected, that skill tells Claude to record the system's line under the profile's `### Systems` heading with this value:

```
live (custom)
```

The change is made through the reconfigure of the plugin's `onboarding` skill. The purpose is that every skill that reads "CMMS connector live" or "CAD connector live" then takes its live path. For the planner, recording that line is what lets skills that check for a live maintenance connector treat the custom connection as live.